**People using our document chat often wander off for a coffee between questions. Five minutes of cache life feels too short. Is it adjustable?**

Yes. Claude API prompt caching lets you set an explicit time-to-live (TTL), the period a cache entry is kept. Add `ttl: "1h"` to the `cache_control` object on the content block, and the entry is kept for one hour in place of the default 5 minutes. The `type` remains `"ephemeral"`. Using the TypeScript SDK:

```typescript
const response = await client.messages.create({
  model: "claude-opus-5-6",
  max_tokens: 16000,
  system: [
    {
      type: "text",
      text: "You are an expert on this large document...",
      cache_control: { type: "ephemeral", ttl: "1h" },
    },
  ],
  messages: [{ role: "user", content: "Summarize the key points" }],
});
```

The longer TTL doesn't loosen the matching: a byte change in the prefix still invalidates everything after it.